**We're a small team. Once the variance-analysis skill in Anthropic's finance plugin writes up our budget variances, I can drop the result straight into our reporting, right?**

No. The variance-analysis skill, part of the finance plugin in the anthropics/knowledge-work-plugins repository, opens with a notice that rules this out: "This skill assists with variance analysis workflows but does not provide financial advice. All analyses should be reviewed by qualified financial professionals before use in reporting." The word "all" leaves no exception for small teams or routine variances. A qualified financial professional should look over each analysis first, whether it is a decomposition into drivers, a waterfall or written commentary, and only then should it go into a report.